`tool_use_id` is the field of a Claude API `tool_result` block that says which tool call the result answers. Its value must match the `id` of the `tool_use` block in which Claude requested the tool. The developer's code runs the tool and then sends the output back in that `tool_result` block. In this Python example, `block` is the `tool_use` block and `result` is what the tool returned:

```python
tool_result = {
    "type": "tool_result",
    "tool_use_id": block.id,
    "content": json.dumps(result),
}
messages.append({"role": "assistant", "content": response.content})
messages.append({"role": "user", "content": [tool_result]})
```